**Q: My guess is that big enterprises are further along with multi-step AI agents than startups are. Does the data back that up?**

It does, at least in Anthropic's 2026 State of AI Agents Report. Enterprises led in agents that perform multi-step workflows at 62%, against 55% for mid-market companies and 53% for startups and small and mid-sized businesses (SMBs). The lead also held for the more advanced categories. For agents working across functions or on end-to-end processes, the shares were 20% of enterprises, 15% of mid-market companies and 13% of startups and SMBs. For agents operating autonomously on complex tasks with limited human oversight, they were 15%, 12% and 8% in the same order.